**List Memories on Claude Platform on AWS**

List Memories, the beta endpoint that lists a memory store's text documents, uses the host `aws-external-anthropic.$AWS_REGION.api.aws` on Claude Platform on AWS. Curl signs the request through `--aws-sigv4` and `--user`. Besides the version and beta headers, the call sends `x-amz-security-token` with the session token and `anthropic-workspace-id` with the workspace ID.

```bash
curl https://aws-external-anthropic.$AWS_REGION.api.aws/v1/memory_stores/$MEMORY_STORE_ID/memories \
    -H 'anthropic-version: 2026-10-21' \
    -H 'anthropic-beta: agent-memory-2026-07-22' \
    --aws-sigv4 "aws:amz:$AWS_REGION:aws-external-anthropic" \
    --user "$AWS_ACCESS_KEY_ID:$AWS_SECRET_ACCESS_KEY" \
    -H "x-amz-security-token: $AWS_SESSION_TOKEN" \
    -H "anthropic-workspace-id: $ANTHROPIC_AWS_WORKSPACE_ID"
```